A platform engineer named Tomás maintains two tool servers for language models. One runs on his laptop and the other is already running at a web address. He needs to tell the test script how to talk to each.

In `scripts/evaluation.py`, the evaluation harness of the mcp-builder skill in Anthropic's anthropics/skills repository, that choice is the `-t`/`--transport` flag. It accepts three transport types for an MCP server: `stdio`, `sse` or `http`. Leaving the flag out gives `stdio`, the default.

The choice changes who starts the server. With `stdio`, the script launches and manages the server process itself, so Tomás should not run it manually. With `sse` (Server-Sent Events) or `http` (Streamable HTTP), he must start the server first, and the script connects to its URL:

```bash
python scripts/evaluation.py \
  -t http \
  -u https://example.com/mcp \
  -H "Authorization: Bearer token123" \
  evaluation.xml
```